Once Claude has finished its response, a late failure no longer spoils the turn in Claude Code. Whether the server returns an error, the connection drops or the stream stalls at that point, the full response is retained and the turn closes as usual. Versions older than v2.1.222 handled a drop or stall after completion differently: they marked the turn as an error and displayed `The response above may be incomplete.`